On a spend limit increase request, `denied` records that an admin declined the member's ask for a higher limit. The Claude Enterprise Spend Limits API returns such a request with `spend_summary` set to `null`, so it carries no live spend figures. The status is terminal for that request, yet the member is not shut out. They may submit a new request right away, and an admin remains free to raise their spend limit directly at any time.